**Opus 5, 5.5, 5.6. Same family, so the same off switch for reasoning?**

Only one of the three has an off switch. Claude Opus 5.6 (`claude-opus-5-6`) and Claude Opus 5.5 (`claude-opus-5-5`) always run adaptive thinking, the mode in which Claude determines when and how much to think, and a request can't turn it off.

Claude Opus 5 (`claude-opus-5`) also uses adaptive thinking if you leave out the `thinking` parameter, but that is just its default. You can disable it as long as effort is `high` or below:

```json
{
  "model": "claude-opus-5",
  "thinking": {"type": "disabled"},
  "output_config": {"effort": "high"}
}
```

On Opus 5.5 and 5.6, what you can still adjust in the Claude API is depth, through the `effort` level in `output_config`.